**The event is called `design_systems_migration_started`, so it only moves design systems, yes? Also, one of mine has an empty `project_types`.**

The name is narrower than the event. This Compliance API activity (`GET /v1/compliance/activities`) marks the start of a migration run that publishes Claude Design projects as claude.ai artifacts, and its `project_types` array lists the kinds of project the run covers. Any of "design_system", "template" and "project" can appear, so templates and regular projects may be included too. As for the empty array, `project_types` is empty on activities that were recorded before the field existed, so it tells you nothing about what that older run covered.